**Our competitor comparisons always describe positioning but never lead to anything we'd build. How do I get Claude Cowork to surface that?**

Ask directly for what still needs a response. Include this wording in your competitive teardown prompt:

```text
everything they shipped last quarter that we haven't answered
```

With competitors' changelogs among the sources Claude browses, this request turns those changelogs into a backlog conversation: a list of recent competitor releases that your product has no reply to yet. It stays separate from the evergreen positioning, meaning the longer-lasting picture of where you win and where you're exposed. You end up with both views from one teardown.